**Q: I'm new to this and want Claude to answer questions using knowledge from my own field. Does Anthropic have a tutorial for that?**

Yes. Anthropic's claude-cookbooks repository on GitHub includes a guide titled "Retrieval Augmented Generation with Claude", found at `capabilities/retrieval_augmented_generation/`. It teaches how to enhance Claude's capabilities with domain-specific knowledge using Retrieval Augmented Generation, abbreviated RAG. According to the repository's Capabilities overview, the guide demonstrates how to build a RAG system from scratch, optimize its performance and create an evaluation suite. That overview also says readers will learn how techniques like summary indexing and re-ranking can significantly improve precision, recall and overall accuracy in question-answering tasks. The main tutorial notebook in the folder is `guide.ipynb`.